The first response has arrived in a youth soccer league's Python script, which asks Claude Opus 5.5 to publish fixtures through a desktop program. The volunteer grabs `response.content[0]` and finds that it isn't always an action, and that more actions may follow it.

With the computer use tool (`computer_toolset_20260801`), the script walks through all blocks in order, passes over anything that isn't a computer call, and builds a `ToolResultBlockParam` for each one that is:

```python
tool_results: list[ToolResultBlockParam] = []
for block in response.content:
    if block.type != "tool_use" or block.toolset_name != "computer":
        continue
    result: ToolResultBlockParam = {
        "type": "tool_result",
        "tool_use_id": block.id,
        "toolset_name": "computer",
    }
    result["content"] = handle_computer_action(block.name, block.input)
    tool_results.append(result)
```

`handle_computer_action` is the volunteer's own dispatcher, which runs the named member with its input. A complete version wraps that call in `try`/`except`, marks failures with `is_error`, and stops executing later actions in the turn.